**Decision guide: which tokens and OAuth scopes a Zoom meeting bot needs**

These questions follow the Meeting SDK bot authentication guide in the Zoom plugin, part of Anthropic's knowledge-work-plugins repository on GitHub.

*Is a JWT signature needed?* Yes, on every join. The signature authenticates the app to the Zoom Meeting SDK. The guide's timeline opens with JWT signatures as the mandatory credential and the ZAK (Zoom Access Key) token, which authenticates the bot as a Zoom user, as an optional extra.

*Is the meeting external?* For external meetings, the guide gives February 23, 2026 as the date from which the signature alone is not enough. The app or bot must also supply one of two tokens, a ZAK token or an OBF (On-Behalf-Of) token, which ties the bot to a specific user attending the meeting. The join parameters `zak` and `obfToken` are mutually exclusive, so only one is passed.

*Which token fits?* The guide compares them this way, including the OAuth scope that each one requires:

| Aspect | ZAK token | OBF token |
|---|---|---|
| OAuth scope | `user:read:zak` | `user:read:token` |
| User must be in the meeting | No | Yes |
| If the token's user leaves | Bot stays | Bot is immediately disconnected |
| Meetings covered | Any meeting | One specific meeting ID |

A bot that should be attributed to a particular attendee uses OBF and therefore needs `user:read:token`. One that must remain after the token owner leaves uses ZAK and needs `user:read:zak`. The guide adds that a ZAK from any Zoom account works, and it suggests a single service account for this purpose.